Consider a classifier on Claude Haiku 4.5 that runs with thinking off and starts the assistant's answer itself, so that the model continues in a fixed format. That final assistant turn in `messages` is called a prefill. Sent to Claude Haiku 5.5, the same Messages API request fails with a 400 error, and disabling thinking does not help. The fix is to finish on a user turn and get the format another way: tools with enum fields for the classification labels, or structured outputs.